**Chat in Claude Desktop on 3P**

Chat is the conversational surface of Claude Desktop on third-party (3P), built for quick questions and drafting. In a Chat conversation, Claude receives a deliberately small set of tools and can use nothing else on the machine. This sets Chat apart from the app's tasks and Code sessions, both of which have access to folders you grant and to a code-execution environment.